**We've deployed plenty of gateways before. I assume the sample config for Claude apps gateway on AWS is provider-neutral, with no upstream or identity provider picked. Correct?**

Not quite; it makes both choices. In the Claude apps gateway on AWS example in the anthropics/claude-code repository (`examples/gateway/aws`), the file `gateway.yaml.example` is a gateway config template shaped for AWS. It uses Amazon Bedrock as the upstream and Okta as the IdP, meaning the identity provider. The README describes it as "Gateway config template, AWS-shaped (Bedrock upstream, Okta IdP)". Because the directory is a working example rather than a supported production deployment, you are expected to adapt the template to your own environment.